An engineer at a physical therapy network is about to connect its appointment follow-up tool to Claude in Microsoft Foundry. The messages contain protected health information (PHI). Someone told her that the network has a signed health data contract with Anthropic, and she wants to know whether that alone lets her go live.

The contract is one requirement among several. Claude in Microsoft Foundry is an eligible service for HIPAA readiness, Anthropic's arrangement for PHI, when the customer has these in place:

* A Business Associate Agreement (BAA) with Anthropic
* The HIPAA configuration enabled on the Azure subscription
* A BAA with Microsoft, for deployments hosted on Azure

Foundry has two hosting options, Hosted on Azure and Hosted on Anthropic, so she needs to know which one her deployment uses. The Microsoft BAA is listed for Azure-hosted deployments; the other two items are required under either option.